`roles` is an optional List of String argument on the `anthropic_organization_users` data source of the Anthropic Terraform provider, which is in public beta. It keeps the users whose `role` equals one of the supplied values, and those values are OR'ed together. An empty list matches nothing.

```hcl
data "anthropic_organization_users" "admins_or_billing" {
  roles = ["admin", "billing"]
}
```

This example, which uses values for a Console or API organization, matches users whose role is either `admin` or `billing`.